**The 400 points at one specific thinking block. I just delete that one and resend?**

Deleting only that block isn't enough. With preserved thinking on the Claude API, removing a block from the middle of the history invalidates every block after it. Delete the block named in the error along with all later `thinking` and `redacted_thinking` blocks. Keep them out permanently, because putting a removed block back invalidates the blocks produced while it was gone.

One exception widens the cut. If the history contains `role: "system"` messages, or two consecutive messages with the same role (two `user` messages in a row, for example), delete every `thinking` and `redacted_thinking` block in the conversation instead of starting from the named one.